**Where each piece of a Python console-tracing script is imported from**

Printing spans for Claude requests in Python takes a client, a way to register a provider globally for the application, the provider itself, and a processor with an exporter. Each job maps to an import. The Claude client is `Anthropic`, from `anthropic`. Registration goes through `trace`, from `opentelemetry`. The span-creating provider is `TracerProvider`, from `opentelemetry.sdk.trace`. Printing is handled by `SimpleSpanProcessor` and `ConsoleSpanExporter`, both found in `opentelemetry.sdk.trace.export`.

```python
from anthropic import Anthropic
from opentelemetry import trace
from opentelemetry.sdk.trace import TracerProvider
from opentelemetry.sdk.trace.export import ConsoleSpanExporter, SimpleSpanProcessor

provider = TracerProvider()
provider.add_span_processor(SimpleSpanProcessor(ConsoleSpanExporter()))
trace.set_tracer_provider(provider)

client = Anthropic()
```